JAKALA, the Milan-headquartered data and AI company, reported a 35 to 40 percent rise in client satisfaction scores on the accounts running its hybrid agent model. Under this model, Claude-based agents analyze account data and propose actions, and a human pod handles review, approval, and execution. Anthropic's case study of JAKALA says the increase on these hybrid-managed accounts was measured through structured client feedback cycles.